Growers using a greenhouse-monitoring dashboard ask for harvest summaries. Most want the usual layout, though a few prefer them without charts. The developer tried a loose sentence of guidance, then a rigid script, and liked neither.

An Agent Skill on Claude Platform can take the middle option, called medium freedom: pseudocode or a script with parameters placed in `SKILL.md`. It suits tasks that have a preferred pattern, tolerate some variation, and change behavior according to configuration. A Python template function shows the shape:

````markdown
## Generate report

Use this template and customize as needed:

```python
def generate_report(data, format="markdown", include_charts=True):
    # Process data
    # Generate output in specified format
    # Optionally include visualizations
```
````

The function carries the preferred pattern, while `format` and `include_charts` are the settings that can change from one grower to the next.